A rough first draft in a Slack thread beats a polished one in a DM (direct message), because teammates can see it, steer it and build on it. Those teammates don't need to have started the thread to take part. With Claude Tag, where people tag Claude in from Slack, a colleague's reply can change the approach or add knowledge the original requester lacked, and a colleague can also take the result and run with it.